Claude Fable 5.2, Claude Opus 5.6 and Claude Haiku 5.5 all use adaptive thinking, in which the model decides how much to think, steered by the effort parameter. Their defaults and cutoffs vary.

| Model | Thinking | Default effort (Claude API) | Reliable knowledge cutoff |
| :--- | :--- | :--- | :--- |
| Claude Fable 5.2 | Adaptive (always on) | `high` | June 2026 |
| Claude Opus 5.6 | Adaptive (always on) | `medium` | October 2026 |
| Claude Haiku 5.5 | Adaptive | `medium` | June 2026 |